Chunk-by-chunk display is how a streaming Claude support chatbot simulates real-time typing: every chunk, a partial piece of the reply, goes on screen as soon as it arrives. A second mechanism accompanies it and stores the full response. That stored copy matters for a user who navigates away from the chat and later returns, because it lets them view the complete answer. Both belong to the implementation steps for streaming in a customer support chatbot.